An event-ticketing company has a Python worker and a TypeScript web server that both call the Claude API. The team wants one troubleshooting chart instead of comparing status numbers by hand in two codebases.

One chart works, because both Claude SDKs use the same class names for HTTP statuses. In Python they live in the `anthropic` package, and in TypeScript they are properties of `Anthropic`.

| Status | Class |
| --- | --- |
| 400 | `BadRequestError` |
| 401 | `AuthenticationError` |
| 403 | `PermissionDeniedError` |
| 404 | `NotFoundError` |
| 409 | `ConflictError` |
| 413 | `ContentTooLargeError` |
| 422 | `UnprocessableEntityError` |
| 429 | `RateLimitError` |
| 504 | `GatewayTimeoutError` |
| 529 | `OverloadedError` |

For any 5xx, such as 500, 504 or 529, both SDKs offer `InternalServerError`. A class also catches its subclasses and the narrower one goes first, so a special case for `OverloadedError` or `GatewayTimeoutError` belongs ahead of the `InternalServerError` handler.